# Decision Guide: Which Way of Contributing to MCP Fits?

The Model Context Protocol (MCP) roadmap, last updated 2026-11-16, names four forms of participation: joining a Working Group (WG) or Interest Group (IG), proposing or commenting on a Specification Enhancement Proposal (SEP), starting an experimental extension, and contributing directly. The right one depends on what you want to do.

**You have a specification change to propose, or an opinion on someone else's.** Use the SEP route. Read the SEP guidelines before anything else, then open a SEP of your own or weigh in on one that exists. SEPs inside the roadmap's priority areas get expedited review and have the best chance of acceptance. Those outside are not rejected automatically, but they face a longer queue and a higher bar for justification.

**Your group has an extension idea to try before a formal proposal.** Start an experimental extension. Under SEP-2133, any WG or IG may experiment in an `experimental-ext-` repository ahead of a formal SEP.

**You want to work on the project's own text or code.** Contribute directly. The MCP contributing guide covers three targets: the specification, the SDKs, and tooling.

**You want to take part in a group's ongoing work.** Join a WG or IG.

| Goal | Route | Starting point |
|---|---|---|
| Propose or discuss a specification change | SEP | SEP guidelines |
| Trial an extension as a WG or IG | Experimental extension | SEP-2133 |
| Work on the specification, SDKs, or tooling | Direct contribution | Contributing guide |
| Take part in a group | WG or IG | Working and Interest Groups page, community channels |